Preserved thinking carries stable status on these model IDs: `claude-fable-5-2`, `claude-fable-5-1`, `claude-mythos-5-2`, `claude-mythos-5-1`, `claude-opus-5-6`, `claude-opus-5-5`, `claude-sonnet-5-6`, `claude-sonnet-5-5` and `claude-haiku-5-5`. The feature determines whether a model can use a thinking block sent back from an earlier turn. It is stable on the Claude API, Claude Platform on AWS, Amazon Bedrock (bedrock-runtime included), Microsoft Foundry, and Claude Models on Google Cloud in both the Anthropic managed and Google managed forms.